Spring orders are piling up at a plant nursery when Anthropic limits its account on a care-label writer. The developer must decide whether to switch the nursery off and wants to know if the limit will pass without intervention.

The answer sits in the nursery's Claude Platform user profile, the record for that end customer. Retrieve it with `GET /v1/user_profiles/{id}` and look at `expires_at` on each entry in `enforcement_actions`. A timestamp gives the moment the action ends by itself. A `null` means the action has no end date.

For an entry with `type` set to `restriction` and a timestamp in `expires_at`, there is no need to stop serving the nursery. A restriction of that kind might cover only some models, and some requests might still succeed while it is open. A ban is different, because it never has an end date.